Priya packaged her team's writing helpers into one folder and installed it for Claude in the browser, in the desktop app's task mode, and in her terminal. In the terminal everything appeared, but in the browser half of it seemed to be missing.

This is how Claude plugins work. The same plugin folder installs in chat (claude.ai on the web, the desktop app, and the mobile apps), in Cowork (tasks in the desktop app), and in Claude Code (the terminal, the IDE extensions, and the desktop app's Code tab). Each surface loads a different subset of the folder's components.

There are two kinds of gap. An ignored component is skipped on that surface and nothing more. A component that can't be installed makes that surface refuse the whole plugin. Priya's plugin did install in chat, so her missing pieces were ignored ones.